"I never set any permissions, so what rule is it following?" asks the engineer behind a hiking club's trail-report compiler, which he saved with the ready-made tools for reading files and searching the web.

The answer is in the response that Claude Managed Agents (beta) returns when the agent, the saved configuration, is created. The pre-built toolset `agent_toolset_20260401` has a default permission policy, `always_allow`, which applies unless the developer configures one. It appears on the tool entry under `default_config`:

```json
{
  "type": "agent_toolset_20260401",
  "default_config": {
    "permission_policy": { "type": "always_allow" }
  }
}
```

His request contained only `{"type": "agent_toolset_20260401"}`, so `always_allow` is in force for the compiler's toolset. A different rule takes effect only if he configures a permission policy himself.